Reinforcement learning from human feedback, or RLHF, starts from a pretrained language model and trains it to behave in ways consistent with human preferences. The feedback consists of humans ranking a set of two or more example texts. The reinforcement learning process then encourages the model to prefer outputs similar to the higher-ranked examples. RLHF can help a model follow instructions more effectively or act more like a chatbot, and Claude has been trained with it.